A monitor for an analytics team's SQL-helper plugin polls `GET /v1/organizations/plugins/{plugin_id}` and shows a passing scan. Meanwhile a newer edit, saved in claude.ai, still hasn't reached analysts, and the developer can't see why.

The monitor is reading the wrong object. In the Claude Enterprise Plugins API, the plugin object's `content_scan` covers only its served version. When content scanning is on, a version saved in claude.ai or stored by a Git synchronization might wait for its scan, stored but not yet served, and the plugin object does not describe that scan.

To see it, read the version itself:

```
GET /v1/organizations/plugins/{plugin_id}/versions/{version}
```

The waiting version is normally the newest one, which `latest_version_id` points to. It might never be served, for example when its scan fails, so the monitor should not poll for `latest_version_id` and `served_version_id` to match.